# Worked Example: A React Component for Zoom Component View

This example follows the basic React pattern in the Zoom plugin's Component View skill (partner-built, in anthropics/knowledge-work-plugins). Component View is the Zoom Meeting SDK for Web variant that renders a meeting inside a container element.

The client is typed from the return value of `createClient`, held in a `useRef`, and created once in an effect whose dependency array is empty. A second ref points to the container div.

```tsx
import ZoomMtgEmbedded from '@zoom/meetingsdk/embedded';

type ZoomClient = ReturnType<typeof ZoomMtgEmbedded.createClient>;

const clientRef = useRef<ZoomClient | null>(null);
const containerRef = useRef<HTMLDivElement>(null);

useEffect(() => {
  if (!clientRef.current) {
    clientRef.current = ZoomMtgEmbedded.createClient();
  }
}, []);
```

Joining happens in a `useCallback` function that does nothing until both refs are filled. It asks the backend for `signature` and `sdkKey`, awaits `init()`, then awaits `join()`.

```tsx
const joinMeeting = useCallback(async () => {
  if (!clientRef.current || !containerRef.current) return;
  try {
    const { signature, sdkKey } = await fetchSignature(meetingNumber);
    await clientRef.current.init({
      zoomAppRoot: containerRef.current,
      language: 'en-US',
      patchJsMedia: true,
      leaveOnPageUnload: true,
    });
    await clientRef.current.join({ signature, sdkKey, meetingNumber, password, userName });
    setIsJoined(true);
  } catch (err) {
    setError(err instanceof Error ? err.message : 'Failed to join');
  }
}, [meetingNumber, password, userName]);
```

That `join()` call supplies all four required parameters: `signature`, the SDK JWT string from the backend; `sdkKey`, the SDK Key or Client ID string; `meetingNumber`, a string or number; and `userName`, the display name string. Success flips `isJoined`, and a failure lands in the error state. In the rendered output, the container div is given `style={{ width: '100%', height: '500px' }}`.